**What an identity provider needs to know about Claude for Government**

To register Claude for Government as an application, an identity provider needs a return address and an identifier. A provider field named Identifier, Entity ID or Audience URI wants the unique value by which it recognizes the application, shown on the single sign-on card as **SP Entity ID / Audience**. A field named Redirect URI (OIDC) or Assertion Consumer Service URL (SAML) wants the address users return to after authenticating. One value serves both protocols, and the card labels it **Redirect URI / ACS URL**.